**Q: My Claude skill's script has to call our issue tracker. I was going to hardcode my API key, or maybe tuck it in a file under assets so it's out of the code. OK?**

Neither is OK. API keys, passwords, and other credentials don't belong in a script or anywhere else in a custom skill, and that includes `assets/`, `references/`, and `SKILL.md`. Everyone you share the skill with receives its files, so your key would travel with them.

When a script needs to reach an outside service, have Claude use a connector for that service instead. A connector links Claude to the service, and each person signs in with their own account. The skill can still tell Claude how to use that connector.